Transcripts of a Claude Managed Agents (beta) session stay stored until you delete them, since a session is a stateful resource. The same feature's session threads, one for each agent in a multiagent session, carry a matching data handling status. Unless you run self-hosted Managed Agents under Legacy ZDR, they are not eligible for zero data retention (ZDR).